`autoUpdatesChannel`, which picks the release channel for Claude Code's background auto-updates and `claude update`, can go in any settings file: `~/.claude/settings.json`, `.claude/settings.json`, `.claude/settings.local.json`, or the managed settings an organization deploys. Setting it in managed settings enforces one channel across the organization. Homebrew installs ignore the key wherever it is set.

```json
{
  "autoUpdatesChannel": "stable"
}
```